Lucía runs test automation for a point-of-sale vendor. She wants to try a newer Claude model and have it operate the desktop app under test, but her harness is pinned to version 10.2.0 of the Anthropic C# SDK and she cannot find the options she has heard about. The release she needs is 10.3.0 (2025-11-24). It added support for the Claude Opus 4.5 model and for four capabilities: Effort, advanced tool use features, Autocompaction and Computer Use v5. Computer Use v5 is the one that matches her desktop testing. Lucía should move the `Anthropic` package to 10.3.0 or later. Version 12.0.0 (2025-12-10) listed the same support again, but going to 11.0.0 or 12.0.0 also brings a breaking change: properties switched to readonly types.